**Am I only charged for the new tool result on the follow-up?**

*I'm estimating spend for a Claude Messages API app with tools. I assumed the question and tool definition were paid for once, on the first call.*

They are billed again. The second request of a tool loop repeats everything from the first and adds to it, so it is billed for the tool definition, the question, Claude's tool call and the tool result. Input therefore grows from the first request to the second.

The `usage` object in each response shows the change. In a `get_weather` example with `claude-opus-5-6`, `input_tokens` was 610 for the first request and 720 for the second. Include the input of both requests in your estimate for a single answer.